**Can a Claude Team plan have conflicting Okta SCIM and SSO emails?**

Team plans lack SCIM provisioning, so there is no SCIM-sent email that could disagree with the one Okta asserts at single sign-on. An admin troubleshooting a Team plan login can therefore rule this cause out. An admin of a Claude Enterprise plan or a Console organization that provisions people through SCIM should keep it on the list, since those are the setups exposed to the Okta SSO/SCIM email mismatch.